Priya starts law school in two weeks, and her older cousin Dev is studying for the bar. Both want an AI study partner that makes them do the thinking, and they wonder whether one tool could suit them both. The Law Student Plugin in Anthropic's claude-for-legal GitHub repository is meant for law students from 1L (first year) through bar prep, so it covers both of them. Its README describes it as "Learning mode, not answer mode." It offers Socratic drilling that asks the student questions and pushes back on sloppy reasoning, along with case briefing, outline building, flashcards, grading of IRAC essays (issue, rule, analysis, conclusion), cold-call prep, writing feedback that never rewrites, and exam forecasting from past professor exams. Priya and Dev would each get a setup calibrated to their own classes, bar jurisdiction and learning style.